**Registering your own cloud bucket with the Claude API**

An organization that wants the Claude API to know about a bucket in its own cloud account begins by registering that bucket. The registered bucket, called External Storage, starts out as `pending_configuration`, and its verification waits until activation. The beta organization endpoint that handles this first step is Create External Storage, called with a POST request:

```
POST /v1/organizations/external_storage
```